The Java LSP (Eclipse JDT.LS) plugin, which integrates the Eclipse JDT Language Server with Claude Code, supports Java versions 1.8 through 24. It works with three kinds of project configuration: Maven, Gradle, and standalone Java projects. This supported range is separate from the plugin's own requirement, which is a JDK (Java Development Kit) of version 17 or later.